# Before and after: replacing `"default"` with named fallback models

A team used server-side fallback on the Claude API (beta) with `fallbacks` set to `"default"`. They wanted their own `max_tokens` and `thinking` on the model that answers after a safety classifier's refusal. Default routing offers no entry for settings, so they switched to a list.

**Before: Anthropic's routing.** The refusal's category chose the model, through a per-model mapping that Anthropic can change. One fallback level existed, and a second refusal became the response. Unsuitable models were left out: a model the team couldn't access was dropped with no error, a model lacking async tools support was skipped on requests that used async tools, and a model that would resize an `"oversized_image": "error"` image was dropped. The refusal stood when a category had no recommended model or when no accessible model remained.

**After: the team's own list.**

```json
{ "fallbacks": [ { "model": "MODEL_ID", "max_tokens": 2048 } ] }
```

`MODEL_ID` is a placeholder. Compatibility is now the team's job. Their requests use mid-conversation changes, so each listed model must support `system` messages, which rules out Claude Sonnet 5. Per-message effort is a `system` message and falls under that rule too. Claude Opus 4.8 ignores per-message effort without an error.

**The header.** `"default"` required `server-side-fallback-2026-07-01`. A list also works with `server-side-fallback-2026-06-01`, but the team stayed on the newer beta after comparing them. The older one returns a 400 error when a fallback model doesn't support the request's `thinking`, effort, or task budget, until the whole field is set on the entry. It also treats an entry's `output_config` as a full replacement instead of a field-by-field merge, and it reads `null` as not set.